**I got `mcp_authentication_failed_error`, but as far as I know the secret in my vault is correct. What else can cause it?**

Claude Managed Agents (beta) reports this error type whenever authenticating to a Model Context Protocol (MCP) server fails, and three situations lead there:

1. The server refused the credential that came from the vault attached to the session.
2. The server demanded authentication, but no matching credential had been configured.
3. Refreshing an OAuth token failed.

With a correct secret, look at the second and third. Credentials are matched by URL, so if the credential's `mcp_server_url` differs from the declared `url` in path, subdomain, or non-default port, it doesn't match. Without a match the connection is tried unauthenticated, and a server that requires authentication causes this error.